**Troubleshooting: a Claude Code `install-plugin` link in VS Code doesn't behave as expected**

The Claude Code VS Code extension accepts links that begin with `vscode://anthropic.claude-code/install-plugin` and lead to the installation of one plugin. These are the symptoms people report and what each one means.

**The link fails with `Invalid plugin installation URL`.**
Look at the `marketplace` query parameter. The extension doesn't accept a marketplace's name there. It needs the marketplace's source, in one of three forms:

- a GitHub `owner/repo`
- an `https://` URL
- a git SSH address, for example `git@github.com:owner/repo.git`

If the value is a name, replace it with the source and open the link again.

**The link shows up as plain text in GitHub.**
GitHub renders this URL as plain text. Put the URL in a code block when you post it there.

**The dialog asks to add a marketplace instead of showing the plugin.**
This is expected when the plugin's marketplace isn't configured in your Claude Code yet. The plugins dialog asks you to add the marketplace first.

**VS Code opened, but the plugin isn't installed.**
The link is working as designed. It starts or focuses VS Code, opens the chat panel, and brings up the plugins dialog on the plugin's scope choice. Installation waits for you to select a scope. If you closed the dialog without choosing one, nothing was installed, so open the link again and make the choice.